An interface built on Claude Managed Agents on Amazon Bedrock (beta) may want to show a reply piece by piece, or indicate that extended thinking has started. Reply pieces come as `content_delta` fragments when the session stream is opened with `event_deltas[]=agent.message`. The thinking indicator has no fragments: it is a start signal that lasts until the `agent.thinking` event arrives, and it is enabled with `event_deltas[]=agent.thinking`.